Priya buys media for a running-shoe label. Her search campaigns look brilliant and her video campaigns look weak, but she suspects customers see the videos first and search later. She also wonders how her ads compare with rival brands'.

Adspirer Marketing Analytics & Attribution, a read-only plugin in the Claude marketplace, addresses both concerns. It provides multi-touch attribution context across paid channels, a view that considers several ad contacts on the way to a conversion rather than a single one. It also offers competitor ad research shown beside the user's own creatives, and its tools include `competitor_ads_research`.

The listing gives the purpose of its attribution and funnel analysis this way: "so you can see where budget is being over- and under-credited." Priya can use that context to test her suspicion before she shifts any money.